**One-liners for npm, pip, Bundler and Composer**

*We've got four small repos (TypeScript, Python, Ruby, PHP) that will each try the Claude Managed Agents beta. Which command adds the Anthropic SDK to each?*

Run the matching line in each repository:

```bash
# TypeScript
npm install @anthropic-ai/sdk

# Python
pip install anthropic

# Ruby
bundle add anthropic

# PHP
composer require "anthropic-ai/sdk" "guzzlehttp/guzzle:^7"
```

Two naming patterns are at work. Python and Ruby both call the package plain `anthropic`. The npm package is the scoped `@anthropic-ai/sdk`, while Composer uses `anthropic-ai/sdk` with no leading `@`. The PHP line is also the only one of the four that names a second package: it requires Guzzle 7 (`guzzlehttp/guzzle:^7`) in the same command as the SDK, so copy the whole line.